In a greenhouse-control app, Claude starts with sensor-reading tools only. Once the grower switches to manual mode, it should gain a vent-opening tool and lose the scheduling one. The developer currently throws the session away and builds a new one with a different tool list.

The SDK's tool runner (beta) has helpers that change the available tools during the loop:

- Python and Ruby: `add_tools()` and `remove_tools()`
- TypeScript and PHP: `addTools()` and `removeTools()`
- Java: `addTool()` and `removeTool()`
- C# and Go: `AddTools()` and `RemoveTools()`

Three conditions apply. The model must support mid-conversation system messages and tool changes. The runner must be created with the `inline-tools-2026-09-15` beta, which both helpers need. And the platform must accept that beta.

These helpers are preferable to editing the tool list that the runner already sent, since a message thread doesn't allow that edit and it invalidates preserved thinking blocks.